No network access and no API key are available to commands issued during this agent-driven pull request review. A shell prefix places each command in a bubblewrap jail, and that jail is also where the recipe's own code carries out its test runs. The arrangement comes from `pr_review_crew`, the notebook "Unblocking code review with the Claude Agent SDK" in anthropics/claude-cookbooks.